Strict tool use (`strict: true` on tools) runs through the same grammar pipeline as the rest of Claude's structured outputs, so one zero data retention (ZDR) status covers both. That status is qualified eligibility, and restrictions apply to Covered Models. Under it, neither the prompts nor Claude's outputs are stored. The JSON schema is the exception: it alone is cached, and it can stay cached for up to 24 hours since it was last used.